**When a fetched skill file is not what the listing promised**

Suppose a host reads a skill file from an MCP server and its SHA-256 hash differs from the digest published for that file in the skill's `resources` list. The bytes might have been damaged, someone might have altered them, or the author might simply have updated the skill since the host fetched the listing. The cause does not change the outcome: the content MUST NOT be used. Comparing every retrieved, listed file with its digest is the mandatory verification step of SEP-2640, the Model Context Protocol Skills Extension proposal (created 2026-04-23, Final).